# Migration note: switching a session to a `self_hosted` environment

This note is for a team that already runs Claude Managed Agents and now plans sessions with a `self_hosted` environment.

## The new duty

With a `self_hosted` environment, the results of the `agent_toolset` become your integration's responsibility, and they are delivered as `user.tool_result` events. Code built on the SDK helpers or the CLI gets this handled automatically. A hand-written integration has to send the events itself. `user.tool_result` is valid for `self_hosted` sessions only.

## Tool events to keep apart

| Kind of tool | Call event | Result event |
| --- | --- | --- |
| Prebuilt (bash, file operations and so on) | `agent.tool_use` | `agent.tool_result` |
| MCP server tool | `agent.mcp_tool_use` | `agent.mcp_tool_result` |
| Your custom tool | `agent.custom_tool_use` | `user.custom_tool_result`, sent by you if the call is allowed |

The custom tool handler should not be repurposed for toolset results. It answers with `user.custom_tool_result`, which is a different event from `user.tool_result`.

## Data retention

A session is a stateful resource, and its transcript stays until you delete it. Managed Agents is not eligible for zero data retention (ZDR), with a single exception: self-hosted Managed Agents under Legacy ZDR. Both parts of that condition matter, so self-hosting alone should not be read as ZDR eligibility. When a session is deleted, `session.deleted` closes any active event stream, and nothing more is emitted afterward.

## Release status

Managed Agents is in beta on the Claude API, Amazon Bedrock, Claude Platform on AWS, and Claude Models on Google Cloud (Anthropic managed). Its beta header is `managed-agents-2026-04-01`.